**Four models for Create Agent and what each is for**

`claude-opus-5-6`, `claude-sonnet-5-6`, `claude-fable-5-2` and `claude-haiku-5-5` are among the values that the `model` parameter of Create Agent (`POST /v1/agents`, Claude Managed Agents, beta) accepts. Anthropic describes `claude-opus-5-6` as powerful intelligence for coding, knowledge work and long-running agents, and `claude-sonnet-5-6` as an efficient model for coding and agents. `claude-fable-5-2` is built for the most ambitious work in coding, enterprise workflows and the sciences. `claude-haiku-5-5` is the fastest model for high-volume, real-time tasks.